List Review Cases is an endpoint of the Claude Platform's beta Compliance API. It lists the review cases of every organization that the calling API key can reach, and its default order puts the newest cases first.

```
GET /v1/compliance/review/cases
```

Unless the `status` parameter is set, the result holds both open cases and closed ones.